Noor's tool lets Claude cancel a customer's equipment rental, and she wants a yes-or-no prompt before it goes ahead, without designing any screens.

Elicitation, a spec-native feature of the Model Context Protocol (MCP), does this. It lets a tool have the user confirm, pick an option or fill a short form with zero UI code and no extra packages. The server sends a flat JSON schema, and the host renders a native form.

The `build-mcp-server` skill (version 0.1.0) in Anthropic's mcp-server-dev plugin attaches a caveat. Host support is new: Claude Code shipped it in v2.1.76, and Desktop is unconfirmed. The SDK throws if the client doesn't advertise the capability. Noor should therefore always check `clientCapabilities.elicitation` first and have a fallback for clients that lack it. The skill's `references/elicitation.md` holds the canonical pattern.